Reading the content of a skill's `SKILL.md` over MCP takes one `resources/read` call and does not depend on the skill having been enumerated. Seeing what a skill folder such as `templates` contains takes one `resources/directory/read` call, available when the server declares the `directoryRead` setting. For Python clients, SEP-2640 (the Model Context Protocol Skills Extension, created 2026-04-23) gives non-normative example wrappers for the two calls, `read_directory` for the folder and `read_skill_uri` for the content:

```python
entries = await client.read_directory("skill://pdf-processing/templates")
content = await client.read_skill_uri("skill://acme/billing/refunds/SKILL.md")
```